# What developers want from "disabled", and how to get it

A request that sets `thinking: {"type": "disabled"}` usually serves one of three goals: lower cost or latency, a response without visible reasoning, or no thinking before the answer. On several Claude models the setting returns a 400 `invalid_request_error`, so each goal needs another route.

Models with thinking always on refuse `"disabled"` outright. Leaving the `thinking` field out of the request, or `Thinking` in C# and Go, gives adaptive thinking. For cost and latency, the control is the effort level, set through `output_config.effort`. The error message recommends `low` when the aim is as little thinking as possible:

```json
{"output_config": {"effort": "low"}}
```

The second goal requires no change at all. Always-on models omit the thinking text by default, so a developer who only wanted it hidden already has that result.

Claude Mythos Preview belongs to the always-on group and rejects `"disabled"` like the rest, and omitting the field is the fix there too. Its message differs because it is the one always-on model that also accepts extended thinking: `Thinking defaults to adaptive mode when not specified; use "thinking.type.enabled" with "budget_tokens" for extended thinking.`

Claude Sonnet 5.5 offers a path to the third goal. It rejects `"disabled"` but provides a separate value, `thinking: {"type": "between_tools"}`, which turns off up-front thinking and must be paired with `high` effort or lower. That value is specific to Claude Sonnet 5.5. Any other model answers with a 400 whose message starts `"thinking.type.between_tools" is not supported for this model.`